# Troubleshooting: a PHP stream delivers all events at the end

**Applies to:** streaming responses from the Claude API with the Anthropic PHP SDK.

**Symptom.** You open a stream, which uses Server-Sent Events (SSE), and loop over it. Nothing prints while the response is being produced, and then every event type appears together once it completes.

```php
$client = new Client();

$stream = $client->messages->createStream(
    maxTokens: 1024,
    messages: [['role' => 'user', 'content' => 'Hello, Claude']],
    model: Model::CLAUDE_OPUS_5_6,
);

foreach ($stream as $event) {
    echo $event->type . PHP_EOL;
}
```

**Cause.** This pattern points to the HTTP client. The SDK relies on PSR-18, a PHP HTTP client standard, and automatically discovers whichever PSR-18 client is installed. Streaming only works incrementally when that client returns the response body piece by piece. A buffering client hands the body over at completion, so `foreach` yields everything at once.

**Fix 1: install Guzzle.** When Guzzle is the discovered PSR-18 client, the SDK configures it for streaming automatically, which is the reason Guzzle is recommended.

**Fix 2: supply your own streaming client.** Pass a streaming-capable PSR-18 client in the `streamingTransporter` request option:

```php
use Anthropic\RequestOptions;
use GuzzleHttp\Client as GuzzleClient;

$myStreamingClient = new GuzzleClient(['stream' => true]);
$client = new Client(
    requestOptions: RequestOptions::with(streamingTransporter: $myStreamingClient),
);
```

**A different symptom: the stream fails after going quiet.** By default, a stream that has started fails after 5 minutes without data. The `streamIdleTimeout` request option changes this limit. It takes seconds and is set with `RequestOptions::with(...)`, on the client or on one request.